"Preparing your security program for AI-accelerated offense" is security guidance that Anthropic published in the same week it announced Project Glasswing. Among its points is that patching covers only known vulnerabilities in software an organization depends on, while the organization's own codebase holds unknown ones. Anthropic argues that most long-running production code has had many human reviews but has never been examined by a frontier model. That kind of analysis tends to surface previously overlooked issues, so scanning proactively can identify flaws within reach of modern LLMs before attackers discover them.